**Briefing: what the Claude in Chrome pilot was meant to produce**

**Subject.** The research preview of Claude in Chrome, Anthropic's extension for letting Claude act within the Chrome browser, announced on August 25, 2025.

**Entry route.** Interested users put their names on a waitlist at claude.ai/chrome. Those granted access installed the extension from the Chrome Web Store and used their Claude credentials to authenticate.

**Purpose.** According to Anthropic, the preview allowed it to work with trusted users under authentic conditions. The expected result was evidence on which of the protections then in place were effective and which still needed work.

**Planned uses of the findings.** Anthropic set out three areas that it would improve with insights from the pilot:

| Area | What Anthropic said it would do |
|---|---|
| Underlying models | Refine them, teaching them to recognize attacks and account for the related behaviors |
| Prompt injection classifiers | Refine them, and ensure that safety classifiers catch anything the model itself misses |
| Permission controls | Develop more sophisticated ones |

**Inputs for each area.** The model and classifier work depended on uncovering real-world examples of unsafe behavior, along with new attack patterns that aren't present in controlled tests. Prompt injection here means instructions that malicious actors conceal in websites, emails, or documents so that an AI performs harmful actions without the user knowing. The permissions work drew on a different lesson: how users want to work with Claude in their browsers.

**Status of these statements.** All three items were commitments about future work, stated by Anthropic in August 2025 when the pilot began.